Three services take part in the retrieval-augmented generation example that the Claude Cookbook published in February 2024, so three credentials are needed. Claude answers the questions, Pinecone stores the vectors and Voyage AI creates the embeddings; the notebook describes the Pinecone and Voyage AI keys as free. In the Python notebook "Retrieval-augmented generation using Pinecone", these keys go into the variables `ANTHROPIC_API_KEY`, `PINECONE_API_KEY` and `VOYAGE_API_KEY`. The libraries, including the `datasets` package, come from this command:

```python
%pip install anthropic datasets pinecone-client voyageai
```